**Q: I want an exhaustive switch over batch outcomes in the Claude API. What are all the possible statuses for a single request's result?**

There are four values for `type` on a Message Batch `result`, each with its own object shape:

- `"succeeded"` is a `MessageBatchSucceededResult`.
- `"errored"` is a `MessageBatchErroredResult`.
- `"canceled"` is a `MessageBatchCanceledResult`.
- `"expired"` is a `MessageBatchExpiredResult`.

Note the spellings: `"canceled"` has one l, and the failure case is `"errored"`. In Python, with `item` as one parsed line of the `.jsonl` results file:

```python
kind = item["result"]["type"]
if kind == "succeeded":
    print(item["result"]["message"])
elif kind == "errored":
    print(item["result"]["error"])
elif kind in ("canceled", "expired"):
    print("not attempted:", kind)
```